# Worked example: reading a large log file in Claude Code

A developer asks Claude Code to look at two text logs from a failed build: `test.log`, which is under 256 KB but long, and `build.log`, which is 900 KB. Claude uses the Read tool, which accepts a file path and returns the file's contents with line numbers.

**First file.** A single Read call returns content only up to a token limit, and `test.log` exceeds it. Claude receives the first page together with a `PARTIAL view` notice. The notice states how much of the file arrived and how to get more with the `offset` and `limit` parameters, which Claude uses to read a large text file in pages.

**Second file.** Because `build.log` is over 256 KB, a whole-file read yields no first page. Claude gets an error telling it to read a portion with `offset` and `limit`, or to search for specific content with the Grep tool. The same error appears when an `offset` or `limit` read is itself over the token limit.

**Getting everything at once.** The developer would rather have the log read in one call, and says so:

```text
Read the entire build.log file.
```

A request for the entire file lets Claude set `allow_large: true`, which goes past the default limits when the context window has room. This needs Claude Code v2.1.296 or later.

**Changing the limit itself.** If the per-call token limit doesn't suit the project, the developer can change it by setting the `CLAUDE_CODE_FILE_READ_MAX_OUTPUT_TOKENS` variable.